`bundle_id` is a keyword argument of `retrieve` for Bundle targets in the Python SDK, passed alongside the target ID. A Bundle target is the Claude Tag API's record of one Bundle attached to one Slack channel or workspace. It doesn't hold its Bundle's ID, so requests for it need both IDs. The API is in beta for Claude Enterprise organizations only.

```python
client = anthropic.Anthropic()

target = client.beta.organization.claude_tag.bundles.targets.retrieve(
    "btgt_011CZkZpBv9yQd6wKhAr8MnU1CZkZwPd5fSj8tMxUr3ZcH",
    bundle_id="capp_011CZkZjLP1cWxj5EtMmdgbq",
)

print(target.type)
```